An orchestra's ticket-office tools have Anthropic's enterprise safeguards available, but the linked organization that drafts rehearsal schedules doesn't, although it handles no health data.

On Claude Platform, accepting the terms grants Enterprise Frontier Safeguards (EFS, in beta) only to organizations that don't process protected health information (PHI). For a linked organization in this position, the admin signs in to the Verification Portal, clicks **Change** at the end of its **Enterprise Frontier Safeguards** page and answers the PHI question. If **Change** or the question is missing, the account team is the contact. One exception matters: a company with both a Business Associate Agreement (BAA) and Legacy Zero Data Retention (ZDR) might already hold PHI in its current organization. It keeps the no-PHI record off that organization and must not answer **No** for it.